Telling a delegated worker to "get a second opinion before finishing" won't produce a consultation in Claude Managed Agents (beta). When a session's agent hands a task to a subagent, that subagent has no way to ask the session's guidance model for help with planning or review. An instruction of that kind belongs with the agent on the primary thread, the only thread that can consult the model configured in the `advisor` setting. On Amazon Bedrock no thread can, since advisor models are unavailable there.